# How a GitLab job's token becomes Google credentials for Claude Code

When Claude Code runs in GitLab CI/CD (a beta integration maintained by GitLab) against Google Cloud's Agent Platform, it authenticates through Workload Identity Federation. No service account key has to be stored. Authentication passes through three stages.

**GitLab issues the token.** The job's `id_tokens:` block makes GitLab mint an OIDC token and expose it as `GITLAB_OIDC_TOKEN`. Its `aud` (audience) has to equal the audience value configured on the Workload Identity Pool provider, such as the GitLab instance URL.

```yaml
id_tokens:
  GITLAB_OIDC_TOKEN:
    aud: https://gitlab.example.com
```

**The job describes how to use it.** The token is saved to a file, and a credential configuration of type `external_account` is written beside it. Google's auth libraries learn where to read the token from the `credential_source` entry.

```bash
printf "%s" "$GITLAB_OIDC_TOKEN" > /tmp/oidc_token
cat > /tmp/cred.json <<EOF
{
  "type": "external_account",
  "audience": "//iam.googleapis.com/${GCP_WORKLOAD_IDENTITY_PROVIDER}",
  "subject_token_type": "urn:ietf:params:oauth:token-type:jwt",
  "token_url": "https://sts.googleapis.com/v1/token",
  "credential_source": {
    "file": "/tmp/oidc_token"
  },
  "service_account_impersonation_url": "https://iamcredentials.googleapis.com/v1/projects/-/serviceAccounts/${GCP_SERVICE_ACCOUNT}:generateAccessToken"
}
EOF
```

Here `GCP_WORKLOAD_IDENTITY_PROVIDER` and `GCP_SERVICE_ACCOUNT` are CI/CD variables that hold the provider resource name and the service account email.

**Tools pick up the configuration.** Claude Code finds it through Application Default Credentials once `GOOGLE_APPLICATION_CREDENTIALS` names the file. The gcloud CLI logs in with the same file and is then pointed at the project whose ID is in `GCP_PROJECT_ID`.

```bash
export GOOGLE_APPLICATION_CREDENTIALS=/tmp/cred.json
gcloud auth login --cred-file=/tmp/cred.json
gcloud config set project "$GCP_PROJECT_ID"
```

Two controls should accompany this keyless design: make the trust conditions specific to the repository, and give the service account the least privilege it needs.